**Q: I'm scripting a loop that tries every Claude credential from our `limited` sandboxes to see who owns it. Anything to exclude?**

Leave out any token that your code sends to a `/v1/claude_code/routines/` URL. It is a Claude Code routine token, and a valid request starts a run, so never test it.

Ownership can be settled without a request. The token belongs to the claude.ai organization that owns the routine. Switch to that organization and read its **Organization ID** in claude.ai > Settings > Account, or ask the routine's owner for it. Compare that ID with the ID of the organization that runs your Claude Managed Agents (beta) session. Trust gives no exemption here: a routine token from a trusted organization is still treated as another organization's key.